**Citations and tokens in the Claude API: input, output and later turns**

Citations affect token counts in three places. On input, enabling them adds a slight increase, caused by system prompt additions and by document chunking. On output, they are very efficient: the model emits citations in a standardized internal format, which is then parsed into cited text and document location indices. The resulting `cited_text` field is a convenience and is left out of output tokens. When it is passed back in subsequent conversation turns, it is left out of input tokens too.